**When a new AI model ships, can't I just look at its published scores to decide whether it's better for my lab?**

Those numbers are a weak guide. Claude Academy's AI Fluency for Scientists (beta) course points out that new models come out often and that their public scores say little about your own work. The course has you build your own benchmark, a repeatable way to measure whether AI is getting better at the tasks you care about. With it, you can tell in minutes whether a newly released model is better at your work. The course also has you decide in advance what you will do when that happens.